Clicking any number in the earnings preview should take the reader to the row that documents it. The body wraps each number in an `<a href="#ref-N">` link, and the matching row carries `id="ref-N"`; if even one number is unlinked, the report counts as incomplete. Claims without numbers, such as "Management flagged tariff headwinds", get rows too, with an empty or "N/A" Value. These rows form the mandatory appendix table (Ref # | Fact | Value | Source & Derivation) of the earnings-preview-single skill in the S&P Global plugin.